**Streamable HTTP as the alternative to a local MCP install**

Streamable HTTP is a transport over which a Model Context Protocol (MCP) server can be offered remotely. A server reached this way runs no code on your machine, relies on the protocol's authorization flow in place of a token stored in a local config file, and gets patched in one place. It is the recommended default whenever the server needs none of your files, local tools, or local network and a remote version exists. Remote use does not remove all risk: the protocol threat model (OAuth flows, token handling, confused deputy attacks) applies in place of the local-machine one.